The automated reporting pipeline in the Claude Cookbook notebook "Claude Skills for financial applications" (October 15, 2025) has an expected total running time of 2-3 minutes. That estimate covers all three steps together: the Excel analysis made with the `xlsx` Skill, the PowerPoint summary made with `pptx`, and the PDF documentation made with `pdf`. The Python notebook prints the figure before starting:

```python
print("1. Excel analysis → 2. PowerPoint summary → 3. PDF documentation")
print("\nā±ļø Total pipeline time: 2-3 minutes\n")
```